The Grafana MCP Server is an MCP server, listed in the Claude marketplace on claude.com, whose tools include four for annotations. They are `create_annotation`, `delete_annotation`, `get_annotations` and `get_annotation_tags`. The create and delete tools use the singular word `annotation`, while `get_annotations` uses the plural. The fourth, `get_annotation_tags`, is named for the tags on annotations. The plugin can be added to Claude from its listing.